# Comparing the LawY MCP server's tools: looking versus changing

The LawY MCP server is the part of the LawY plugin that lets users read, write and move documents within their LawY legal matters from Claude. It offers 11 tools in total. Judged by their names, six of them look at content and five of them add, change or organize it.

## Six tools that look at content

Four tools list or search, and each has the word "granted" in its name:

- `list_granted_matters`
- `list_granted_folders`
- `list_granted_documents`
- `search_granted_documents`

Two more tools read:

- `read_document_text`
- `read_original_document`

The three listing tools correspond to three kinds of item: matters, folders and documents. The reading pair differs in what each name refers to, a document's text in one case and the original document in the other.

## Five tools that add, change or organize

- `add_document`
- `request_document_upload`
- `update_existing_document`
- `move_document`
- `create_folder`

Four of these names refer to documents. Only `create_folder` refers to folders.

## How the groups match read, write and move

Reading has two tools named for it, `read_document_text` and `read_original_document`, while moving has one, `move_document`. No tool has "write" in its name. The names that concern putting in or changing a document are `add_document`, `request_document_upload` and `update_existing_document`. Counting four listing and search tools, two reading tools and five tools for adding, changing and organizing gives the full set of 11.